**Experienced Python dev, quick check: why count attempts with `enumerate(..., start=1)` in a fallback credit retry loop?**

The count identifies the final attempt. With fallback credit (Claude Platform beta, header `fallback-credit-2026-07-01`), `attempts` lists `(messages, token)` pairs from continuation down to the simplest retry allowed. Starting at 1 makes `index == len(attempts)` true exactly on the last pair. In this loop, `send()` wraps `client.beta.messages.create`:

```python
for index, (retry_messages, retry_token) in enumerate(attempts, start=1):
    try:
        response = send("claude-opus-4-8", retry_messages, retry_token)
        break
    except anthropic.BadRequestError:
        if index == len(attempts):
            raise
```

A successful retry breaks out. A 400 error on an earlier attempt moves on silently to the next pair, while a 400 on the final attempt is raised to the caller.